Routine calls to Claude should not run on a token that also holds privileged rights such as `org:admin`. In Anthropic's `ant` CLI for the Claude API, scopes persist on the profile after login and ride on each token issued from it, so a privileged profile brings its privileges to every call. The answer is two profiles, for example `admin` for privileged work and `default` for everyday inference, switched with the `--profile` flag or the `ANTHROPIC_PROFILE` environment variable.